**Choosing a way to run Claude Code in parallel**

The right Claude Code feature for parallel work depends on what you need. When file edits must stay separate, use worktrees, which are separate git working directories with their own files and branches. If the goal is dividing a task within one session, subagents are the feature that does it. To have Claude hand a finding from the session in one worktree to the session in another, use cross-session messaging. A project that needs both divided work and isolated edits can combine subagents with worktrees.